**Q: Just confirming before I pass the results along: the Claude Security plugin's Early Reachability Audit isn't a protocol conformance check, correct?**

Correct. The Early Reachability Audit, stage 2 of the attack-surface-analysis skill in the Claude Security plugin for Claude Code, checks reachability ordering. For each message or input type, it compares when the implementation processes the input against when the required ordering permits it. A handler that runs in a state where its message is not yet valid is the kind of gap it reports. It makes no broader compliance claims, so a clean result says nothing about whether the implementation conforms to the protocol in other respects, and it shouldn't be presented as if it did.